**Auto-compact window in Claude Desktop's Claude tab**

Auto-compact in Claude Desktop's Claude tab was changed in Claude Code 2.1.352 for third-party providers. On Sonnet 5.5 and Haiku 5.5 it now uses a 500K window, where it previously used 1M. Admins who want a different size can change it by setting `autoCompactWindow`.